Haruka Kipkemboi runs a small pottery studio and buys supplies online often. Before adding anything to Claude, she wants to see whether a shopping plugin can find products and also reach her past purchases and account. The Shop plugin, listed on the Claude marketplace with the tagline "All your favorite brands," publishes its tool list, meaning the named operations it offers inside Claude.

For finding products, Shop provides three catalog and product tools: `search_catalog`, `lookup_catalog` and `get_product`. Two more concern the shopper's own side: `search_orders` for orders and `get_account` for the account. These five sit alongside Shop's cart, checkout and spend-request tools. The listing describes the everyday use simply: enter a search, such as gift ideas, and get recommended products from local stores to the world's biggest brands.